**Suggestions wait for a click**

Rafael manages a restaurant group. Claude has read his supplier folder and proposed several jobs, including a price comparison and a menu cost review. He wants only the first, and he is concerned that the others are already under way.

They aren't. In a Cowork project, Claude starts none of its suggested pieces of work by itself. Rafael selects the price comparison, which starts a thread on that suggestion. This applies when the organization deploys Claude Desktop with its own model provider and has turned on the project coordinator.

Claude opens the chat with suggestions or questions only in a user's first project, but ideas are available later as well. In any project, Rafael can ask Claude to suggest what to start.